A Claude user who wants to know how a target account's teams are structured, what its reporting lines are or which initiatives are active there can turn to a company research plugin in the Claude marketplace. The same plugin is described as showing an organization's technologies, the people it employs and the roles it is hiring for. These claims come from the marketplace listing for Sumble.